A developer who works in Claude Code every day wanted to know whether Anthropic's developer conference had included a hands-on session about Anthropic's own engineering habits, and who had led it. The session that matched was "How we Claude Code," a workshop on the program of Code w/ Claude 2026 San Francisco. It was scheduled for May 7, 2026, from 10:00AM to 10:45AM, a 45-minute slot, in San Francisco, USA. The listed speaker was Thariq Shihipar of Anthropic, and the session type was Workshop. Its stated subject was how Anthropic engineers actually use Claude Code day to day. Anthropic describes the conference's keynotes, demos, and conversations with the teams behind Claude as recorded at Code w/ Claude 2026 San Francisco and ready to replay.